Consultants use a research assistant built on Claude for very different jobs: a market scan one day, a supplier comparison the next. A fixed report layout fits some of them badly, yet the developer still wants a familiar starting shape.

The flexible form of the template pattern suits an Agent Skill like this one, where adaptation is useful. A Skill's instructions sit in `SKILL.md`, which Claude reads when relevant, and there the template is offered as a default:

````markdown
## Report structure

Here is a sensible default format, but use your best judgment based on the analysis:

```markdown
# [Analysis Title]

## Executive summary
[Overview]

## Key findings
[Adapt sections based on what you discover]

## Recommendations
[Tailor to the specific context]
```

Adjust sections as needed for the specific analysis type.
````

Permission to adapt appears in three places: the opening line, the bracketed placeholders, and the closing instruction to adjust sections.